**Groups that span child organizations and shared Claude projects**

*Our group covers several child organizations. If I share a Claude project with it, does everyone get in? And I figured hiding the group later would shut them out again.*

Neither assumption holds. With group sharing, in beta on Claude Enterprise plans, a shared project stays scoped to its own organization even when the group spans child organizations. Group members gain access only if they also belong to the organization that the project belongs to. Hiding the group doesn't revoke anything, because group visibility determines who can find the group in the sharing picker. After the project is shared, those group members can open it even if the group isn't visible to their organization.